# Decision guide: inline link or numbered reference in an asset-comps analysis?

The writing style guide for asset-comps analyses, `asset-comps/references/04-writing-style.md` in Anthropic's anthropics/life-sciences repository, offers Claude two ways to cite. The default is an inline markdown link, written `[descriptive claim text](source_url)`. The exception is a numbered reference list, in which the text carries markers such as [1] and [2].

**Start from the inline link.** The guide prefers it for four kinds of content:

- quantitative data that readers may want to verify immediately
- clinical trial results and endpoints
- regulatory approvals and dates
- competitive claims about stage, timing or efficacy

**Switch to numbered references only if one of these questions gets a yes:**

1. Is the same source cited 5 or more times? Define it once and refer to it by number.
2. Do multiple sources support a single claim?
3. Is the URL longer than 150 characters, so that it would break reading flow?
4. Is the evidence a licensed database record with no public URL? In that case the Sources list gives the database name, the record ID and the access date, and the text says that the figure is licensed data.

**Then check where the link points.** The guide wants specific URLs rather than homepages. A trial links to its ClinicalTrials.gov study page, `https://clinicaltrials.gov/study/<NCT ID>`, and not to `https://clinicaltrials.gov`. A paper links as `https://pubmed.ncbi.nlm.nih.gov/<PMID>/`, and DOI redirects are avoided when a PubMed ID is available. Company material links to the particular press release or presentation, since the company homepage requires navigation.